# Troubleshooting: Null Fields on a Memory Version (Amazon Bedrock)

**Applies to:** memory stores in the Claude API on Amazon Bedrock (beta). A memory version is one recorded change in a memory's history.

**Symptom.** Retrieving a memory version succeeds, yet `content`, `path`, `content_size_bytes` and `content_sha256` are all `null`.

**Likely cause.** The version was redacted. A redacted version does not make the retrieval fail. The call goes through and those four fields are set to `null`.

**How to confirm.** Look at `redacted_at` on the `BetaManagedAgentsBedrockMemoryVersion` object, which is the field meant for telling whether a version was redacted. In Python, with the response JSON parsed into a dictionary named `version`:

```python
if version["redacted_at"] is not None:
    print(version["id"], "was redacted")
```

Use this check in place of error handling or a test on `content`.

**What else the object carries.** The example 200 response of the Redact a Memory Version endpoint has `type` equal to `"memory_version"`. Besides the four fields above, it includes `id`, `created_at`, `created_by`, `memory_id`, `memory_store_id`, `operation`, `redacted_at` and `redacted_by`. In that example `operation` is `"created"` and `path` is `"/preferences/formatting.md"`.

**Related question: who made the change?** Read `created_by`, a field separate from `redacted_by`. In the example response it is an object whose `type` is `"session_actor"`, and it names the origin of the change with three identifiers:

| Field | Format |
|---|---|
| `session_id` | `sesn_...` |
| `session_thread_id` | `sthr_...` |
| `tool_use_id` | `sevt_...` |